An event ticketing site has a Go assistant that reaches an MCP server through the MCP Connector, a beta feature of the Claude API used via `client.Beta.Messages.New` with `anthropic.AnthropicBetaMCPClient2025_11_20`. Answers sometimes look thin, and the developer wants a debug log of which server tool was called and whether it failed.

That information is in `response.Content`. In the Anthropic Go SDK she switches on each block's concrete type:

```go
for _, block := range response.Content {
    switch b := block.AsAny().(type) {
    case anthropic.BetaMCPToolUseBlock:
        fmt.Println("call:", b.ServerName, b.Name, b.Input)
    case anthropic.BetaMCPToolResultBlock:
        fmt.Println("result:", b.IsError, b.JSON.Content.Raw())
    }
}
```

`BetaMCPToolUseBlock` carries the call, with `ServerName`, `Name` and `Input`. `BetaMCPToolResultBlock` carries the outcome: `IsError` shows whether the result is an error, and `b.JSON.Content.Raw()` returns the raw content.